**Q: Backend code has no page to screenshot. How does the agent in riv2025-long-horizon-coding-agent-demo prove that a backend test passed?**

A result file takes the place of the screenshot. In Anthropic's archived riv2025-long-horizon-coding-agent-demo, the agent runs the script `backend-verify.cjs`, which writes `screenshots/test-id-result.txt` and `screenshots/test-id-console.txt`. The result file must contain both of these strings:

```
VERIFIED_BY: backend-verify.cjs
RESULT: PASS
```

The agent must `Read` both the result file and the console file before it can mark the test as passing in `tests.json`, the file that records test status. `_validate_test_result_modification()` in `src/security.py` enforces this rule, as it does the Playwright rule for frontend tests.